**One reporting library, several analytics endpoints**

Sofia is writing a shared helper that adds a per-product breakdown to every Claude usage report her finance team pulls. It works on some reports, shows fewer products on another, and is refused on the projects report.

The Claude API's organization analytics endpoints use the canonical Cost & Usage product names: `chat`, `claude_code`, `cowork`, `office_agent` and `chat_cowork_unified` (Chat and Cowork unified). Support differs by endpoint:

- On `/plugins`, only `cowork`, `claude_code` and `chat_cowork_unified` occur, because they are the only surfaces with plugin attribution.
- On `/artifacts`, only `chat`, `claude_code`, `cowork` and `chat_cowork_unified` occur, because they are the surfaces that create artifacts.
- `/apps/chat/projects` does not support the product dimension and rejects a `product` entry in `group_by[]` or `filter[]`.

Her helper should skip `product` for `/apps/chat/projects` and expect the shorter lists on the other two.